Brand Tone Skills - Automations.app is a plugin listed in the Claude marketplace on claude.com. It contains 12 AI agent skills, which its listing describes as independent. Together they cover brand tone strategy, voice and tone guides, messaging, on-brand copy, terminology, product microcopy, localization and consistency review. Among the included skills are brand-voice-audit, brand-voice-guide-builder and brand-voice-localization.